`~/.claude/channels/telegram/access.json` is the configuration file of the Telegram plugin for Claude Code (`telegram@claude-plugins-official`), which connects a Telegram bot to a Claude Code session. It holds the settings that decide who may reach the bot and how replies are delivered. The file does not have to exist. When it is absent, the plugin acts as though the policy were `pairing` and the lists were empty, so the first direct message (DM) triggers pairing: the bot replies with a 6-character code and drops the message until the sender is approved.